**Q: I'm setting up Claude in Microsoft Foundry for the first time and want fast mode on Claude Fable 5.2. What do I need to get right?**

Two things: the hosting and the model ID. On Claude in Microsoft Foundry, fast mode for Claude Fable 5.2 is available for deployments hosted on Anthropic, so confirm that your deployment is of that kind. Fast mode on Foundry also comes with a model ID of its own:

```
claude-fable-5-2-fast
```

Note the `-fast` suffix, which distinguishes it from `claude-fable-5-2`, the model's Claude API ID. Fast mode applies to Messages API requests. Besides Foundry, Claude Fable 5.2 has it on the Claude API and on Claude Models on Google Cloud, both Anthropic managed and Google managed.